Kofi noticed that his script remembers the conversation's identifier only for runs that go well. The failed runs, the ones he most wants to return to, print `undefined`.

His assignment sits inside the success check. In the Claude Agent SDK, an error result also carries the session ID, the value needed to resume or fork a saved conversation. The fix is to set the variable inside the `query()` loop before testing for success. In TypeScript:

```typescript
if (message.type === "result") {
  sessionId = message.session_id;
  if (message.subtype === "success") {
    console.log(message.result);
  }
}
```

And in Python:

```python
if isinstance(message, ResultMessage):
    session_id = message.session_id
```

A single-shot `query()` throws after an error result, so the loop belongs in `try`/`catch` (`try`/`except` in Python). One gap remains: connection or process failures yield no result message, and then the variable stays `undefined` in TypeScript or `None` in Python.